Wei administers Claude Enterprise for a travel company. Booking agents want Claude to work in the Chrome tabs they already have open, and Wei wants to limit it to a short list of supplier sites. He turned on the Cowork built-in browser earlier, but that changed nothing in Chrome.

The agents are asking for Claude in Chrome, the extension that lets Claude act in a user's own Chrome browser. It is managed apart from the built-in browser, in Organization settings > Claude in Chrome. It is on by default on Team plans and off by default on Enterprise plans, so Wei has to enable it.

The same area holds site allowlists and blocklists, which apply when Claude works in the extension. Agents' browsers also need the extension deployed or installed.